**When is it safe to skip `scale` on a hillclimb metric?**

Skip it when the default for the metric's `kind` already matches your scores. In a `hillclimb/v2` `state.json`, `scale` is the upper bound of a metric's raw score range. A `"binary"` metric defaults to 1, while `"float"` and `"judge"` metrics both default to 10. Every other ceiling, 5 or 100 for instance, must be written out. That includes a float that runs from 0 to 1, since the default of 1 belongs to binary metrics only.

```json
[
  { "id": "correct", "kind": "binary" },
  { "id": "clarity", "kind": "judge" },
  { "id": "overlap", "kind": "float", "scale": 1 }
]
```

The first two entries rely on their defaults of 1 and 10, and the third overrides its default.